# Review Checklist: List and Table Mistakes in `docx` Scripts

Anthropic's resume-generator demo, in the `anthropics/claude-agent-sdk-demos` repository, generates a JavaScript file that creates a resume with the `docx` library. The demo's docx skill tutorial, `docx-js.md`, names several list and table mistakes, and a script can be checked against each of them.

**Are any bullets typed as characters?** Look for `new TextRun("• Item")` or `new SymbolRun({ char: "2022" })` standing in for a list marker. The tutorial says never to use unicode bullets, since they yield fake lists that don't work properly. Real Word lists come from the `numbering` config.

**Is the bullet format a string?** In the list level, the format has to read `format: LevelFormat.BULLET`. Writing the string "bullet" in place of the constant breaks a rule flagged as critical.

**Is the width set in only one place?** Two settings are expected together: a `columnWidths: [width1, width2, ...]` array on the `Table`, and `width: { size: X, type: WidthType.DXA }` on every `TableCell`. DXA is the width unit, a twentieth of a point.

**Are borders attached to the table?** They belong on the individual `TableCell` elements instead. The tutorial's example declares `{ style: BorderStyle.SINGLE, size: 1, color: "CCCCCC" }` a single time, assigns it to `top`, `bottom`, `left` and `right`, and hands that four-sided object to each cell as `borders`.

**Does shading use a type other than CLEAR?** To prevent black backgrounds in Word, shaded cells should always use `ShadingType.CLEAR`, as in `shading: { fill: "D5E8F0", type: ShadingType.CLEAR }`.